**Running one office's Claude setup inside a larger agency**

Denise has been put in charge of Claude for the permits office, one of several groups in her agency that use it. She needs one place to look after her own staff, their access and their settings, without touching anything that belongs to the other offices.

In Claude for Government, that place is the organization admin portal. It is meant for organization owners, and it manages the people, seats and settings of a single organization within an agency. Its scope covers users, roles, seat tiers, usage, billing and Config, the page for product settings.

Her colleague Aram oversees several organizations across the whole agency, so his job is different. Someone who manages multiple organizations uses tenant administration instead of this single-organization portal.